Someone on an agency's network who tries to enter a Claude for Government tenant that the agency hasn't allowed is stopped at the sign-in screen itself. The refusal doesn't wait until authentication has finished. This happens because the comparison against the proxy's `Anthropic-Allowed-Tenant-Ids` header, which runs on every request, also runs during sign-in. The early refusal is part of how tenant restrictions work.